**Google variables that stop in-app sign-in on Google Cloud's Agent Platform**

`GOOGLE_APPLICATION_CREDENTIALS`, `GCE_METADATA_HOST`, `GCE_METADATA_IP`, and `METADATA_SERVER_DETECTION` set to `assume-present` each stop Claude Code from using or offering in-app sign-in when a computer's managed settings set them. This holds for Google Cloud's Agent Platform when **Vertex AI base URL** in the Enterprise Admin Console is empty or Google's own service address. Under any other base URL, `METADATA_SERVER_DETECTION` no longer blocks the sign-in. The remaining three are then treated as cloud credentials that keep Claude Code from using the console connection.